A speechwriting tool should show a toast appearing as Claude composes it, including when the text is passed to a tool that fills a teleprompter view.

Message streaming delivers a Messages API response incrementally, as server-sent events, while it is generated. The client should check how the stream ends: `stop_reason` is `"refusal"` when streaming classifiers stop the response for a possible policy violation.

Fine-grained tool streaming serves the teleprompter. It streams a tool's input to the client as Claude writes it, without the server first buffering and checking the JSON, so the text arrives unchecked. One exception concerns strict tools, whose inputs are made to follow the tool's JSON Schema. On models later than Claude 5.5, a strict tool's input can arrive in larger parts or all at once, so the view must cope with a large piece landing together.